**The pattern `in :"agent.tool_use" | :"agent.mcp_tool_use"` (Ruby SDK, Managed Agents beta)**

This alternative pattern matches two event types from a Claude Managed Agents stream: calls to built-in tools and calls to tools on MCP servers. Inside the branch, `event.name` gives the tool's name, and `event.evaluated_permission` reveals whether the call is paused awaiting approval.

```ruby
case event.type
in :"agent.tool_use" | :"agent.mcp_tool_use"
  puts "\n[Using tool: #{event.name}]"
  if event.evaluated_permission == :ask
    # reply with a user.tool_confirmation event
  end
else
  # ignore other event types
end
```